The notice `Raised this conversation's auto-compact window` in Claude Code means the window for that conversation is now above 400K. On current native 1M models, such as Opus 4.7 and later or the Fable models, this happens when each request carries more than about 180K tokens of system prompt, tools and instruction files. Respond by using fewer tools or shorter instruction files; a smaller window can refill right after every compaction. In a terminal session, `/autocompact` shows the raised size.